An IT help desk lead sees that three teams love the new tool, and now the rest of the department wants in. Anthropic's guide "Deploying Claude across your organization" covers this in the Scale phase of a Claude Cowork rollout, Months 4-6, when the department aims for Level 4, a maintained bundle of skills, subagents and connectors. The guide lists three actions: set up an admin-provisioned plugin marketplace, encode what the pilot learned as org-wide skills, and onboard the next wave of users. It also lists what success looks like. Skills are shared across teams, new hires ramp on encoded workflows, and support tickets asking "how do I" decline, which the help desk lead can watch in his own queue.